The Sales/BD template in the S&P Global plugin's tear-sheet skill is meant to be the warmest, most readable of the skill's tear sheets. Its content should be rigorous, while the formatting should feel like a briefing memo and not a data terminal. Body text uses the full 9pt (size: 18) with no compression, putting readability over density. Body paragraphs use 1.15x line spacing, slightly more generous than the default. The formatting notes describe whitespace in this template as "a feature, not waste."